**Three places a secret could go in Claude Managed Agents, compared**

An agent that calls a third-party API or runs an authenticated CLI needs an API key, token or service-account credential to be applied somewhere. Two placements are sound and one is not.

| Placement | What the agent sees | Verdict |
|---|---|---|
| Vault `environment_variable` credential | An opaque placeholder in its shell | First choice in cloud environments |
| Orchestrator, behind a custom tool | No key at all | For cases the vault does not fit |
| System prompt or user message | The secret itself | Do not use |

**Vault credential.** The real secret replaces the placeholder at egress. Self-hosted sandboxes do not yet support env-var credentials.

**Orchestrator.** This is your process that reads the session's SSE stream and makes the authenticated call itself. Choose it for a self-hosted sandbox, for a client whose local format validation rejects the placeholder, for a secret that must never leave your infrastructure, or for a call that needs host-side binaries. A common worry is that it opens an inbound route, but it exposes no public endpoint. `agent.custom_tool_use` events come down the stream already opened with your Anthropic API key, and `user.custom_tool_result` goes back through `events.send()` with the same key. The process is a client rather than a server, with no unauthenticated listener.

**Prompt or message.** Pasting a key into text looks like a quick workaround, but prompts and messages become part of the session's event history. They come back from `events.list()` and are carried into compaction summaries, so the key is durably stored and readable via the API for the life of the session.